Some notifications in the Model Context Protocol (MCP) belong to no particular request, for example a change to a server's tool list. To receive them under protocol version 2026-07-28, the client opens a channel that stays open for a long time. The client, not the server, starts it, by sending a JSON-RPC request whose method is `subscriptions/listen`. The schema names this message `SubscriptionsListenRequest`.